Claude's Google Drive integration, once enabled, can be directed from the prompt. A user can tell Claude to search for documents with a particular phrase in the title and to fetch other named files. An example is: "Search my Google Drive for documents with 'Midwest Regional' in the title. Also pull our standard pricing sheet." Claude then finds the matching files and synthesizes the relevant information into a proposal deck.